**Code review: UI strings for an app that integrates the Claude Agent SDK**

The pull request adds these labels for an agent named Fixit:

```
dropdown_option   = "Claude Code Agent"
agents_menu_title = "Agents"
agents_menu_item  = "Claude"
about_line        = "Fixit, a Claude Code assistant"
splash            = claude_code_style_ascii_art
```

**`dropdown_option`: change required.** "Claude Code Agent" is not permitted. Use "Claude Agent", which is the preferred form for dropdown menus.

**`agents_menu_item`: approved.** Plain "Claude" is allowed here because the menu around it is already labeled "Agents".

**`about_line`: change required.** "Claude Code" is not permitted either. The mix-up is understandable, because the Agent SDK is Claude Code as a library and gives Python and TypeScript developers the same tools, agent loop, and context management. The name still cannot be used. Since the agent has an existing name, the pattern "{YourAgentName} Powered by Claude" applies, which gives "Fixit Powered by Claude".

**`splash`: remove.** Claude Code-branded ASCII art and visual elements that mimic Claude Code are not permitted. The app should maintain its own branding and not appear to be Claude Code or any Anthropic product.

Revised labels:

```
dropdown_option   = "Claude Agent"
agents_menu_title = "Agents"
agents_menu_item  = "Claude"
about_line        = "Fixit Powered by Claude"
```

Claude branding is optional for partners integrating the SDK, so leaving out the references entirely would also pass review. Any remaining question about branding compliance should go to the Anthropic sales team.